The rate limiting guide in the Zoom plugin for Claude gives examples of how Zoom API endpoints are sorted into rate limit categories. Light includes Get A Meeting, Get Meeting Recordings, Add Meeting Registrant and Update A Meeting. Medium includes Create Meeting, List All Recordings, Get Past Meeting Participants and List Meetings. Heavy includes Get Daily Usage Report and List Devices. Each category carries its own request limits per account plan.